Dana administers a Claude Enterprise organization that is set up as HIPAA-ready. A friend at another company mentioned that Enterprise now has just one kind of seat for everybody, yet Dana's member list shows two kinds. She wonders whether her account missed an update.

Nothing was missed. HIPAA-ready Claude Enterprise organizations are an exception to the current model. They are provisioned with two separate seat types, Chat and Chat + Claude Code, and they are not eligible for the single Enterprise seat billing model.

Her friend is describing the usage-based Enterprise plan, where one Enterprise seat includes Claude on web, desktop and mobile along with Claude Code. For her own organization, Dana should plan around the Chat and Chat + Claude Code types that appear in Organization settings > Members.